**Sharing an artifact within your organization**

Sharing within your organization is an option for Claude Code artifacts on Team and Enterprise plans. An artifact is an interactive web page published from a session to claude.ai, and this option lets you grant access either to specific people in your organization or to everyone in it. To see the page, each viewer has to sign in to claude.ai as a member of that organization.